Before choosing a hosting provider, the team behind a real-estate search companion wants to know that one trick will travel with them: boiling down weeks of house-hunting chat while leaving the last few exchanges intact. That trick is keep-tail compaction in the Messages API, which requires the beta `compact-2026-09-04`. It is in beta on the Claude API, Amazon Bedrock, Amazon Bedrock (bedrock-runtime), Claude Platform on AWS, Claude Models on Google Cloud (Google managed), and Microsoft Foundry, whether hosted on Anthropic or hosted on Azure.

Platform support does not mean every model is covered, because each platform has its own model list. Claude Opus 5.6, for example, is supported on the Claude API and Claude Platform on AWS but is absent from the lists for Amazon Bedrock and for Foundry hosted on Azure. The team should check its platform and model as a pair.